**The bill dropped but the job finished no sooner**

After cutting a prompt, a developer may find that a long Claude API drafting job costs less yet completes in about the same time. That outcome is expected when nobody uses the result until it is finished. Writing output usually takes most of such a job's time, and removing input does little to that part. The workload is governed by its whole-task wait, for which a shorter prompt is mostly a cost saving rather than a saving in seconds.